A wedding planning agent on Claude Sonnet 5.6 looks up the guest list early in a session and needs it again much later for seating. The developer has enabled automatic clearing of old tool output and assumes the model will be told beforehand, so that it can save its notes to memory.

That assumption is wrong for this model. With context editing, the Claude API beta (`context-management-2025-06-27`) that prunes stale tool results and thinking blocks, Claude Opus 5.6 and Claude Sonnet 5.6 get no warning before tool results are cleared. Cleared content is removed and not replaced by a summary.

The developer has two options. One is to test that Claude Sonnet 5.6 saves what it needs to memory in time, here the guest list. The other is to list the guest lookup tool in `exclude_tools`, so that its results aren't cleared.